**Q: Tool search failed in my Messages API call. I was expecting something like `file_not_found`. Is that one of the codes?**

It isn't; `file_not_found` is a code of the text editor error, `text_editor_code_execution_tool_result_error`. In a Claude Messages API response, a failed tool search puts a `tool_search_tool_result_error` in the `content` of the `tool_search_tool_result` block, and its `error_code` is one of four values: `invalid_tool_input`, `unavailable`, `too_many_requests`, or `execution_time_exceeded`. The object also has an `error_message`, which is a string or null, so check for null before you print or log it. Handle those four codes and you have covered the listed set for tool search errors.